**Briefing: recurring agency work with the itinovo CRM plugin**

*What it is.* itinovo CRM is a plugin in the Claude marketplace. Through it, staff at travel agencies, tour operators and DMCs (destination management companies) handle itinovo, the CRM built for those businesses, by talking to Claude.

*Periodic tasks.* According to the listing, a user can review the departures coming up that week and prepare the documents for them. The plugin also supports a review of the agency's numbers, and entering a period's invoices and payments into the accounting software.

*Unanswered quotes.* The follow-up-open-quotes skill gathers quotes in itinovo that still need an answer. The listing names five states it picks up: sent and not answered, opened, with a change request, expired, and drafts left unsent. The skill suggests a next step for every quote it finds, such as a follow-up task.

*Client correspondence.* Recording a client's emails on the booking is one of the jobs the listing advertises, and log-client-emails is the skill for it. The emails may be in Outlook, Gmail or some other mailbox. The skill locates them through the connector belonging to that mailbox, then records them in the itinovo booking for that client. The purpose, as the listing states it, is that the booking's Communications tab ends up holding the whole history.